**Design note: pointing the "Tool evaluation" harness at a different tool**

The Claude Cookbook's "Tool evaluation" notebook (September 10, 2025; Anthropic Python SDK, `claude-sonnet-4-6`) separates what is being tested from the machinery that tests it. The example run needs only three statements, where `calculator_tool` is the schema dictionary for the demo calculator:

```python
tools = [calculator_tool]
report = run_evaluation(eval_path="evaluation.xml", tools=tools)
print(report)
```

**What changes.** `run_evaluation` takes two inputs, an XML file path (`eval_path`) and a list of tool definitions (`tools`), and returns a report string. A developer with another tool swaps in its schema and a file of matching tasks. The notebook's agent loop calls a tool by its name, so a Python function with the same name as the schema's `name` must be defined.

**What stays fixed.** Every run's report begins with the same four measures: accuracy as correct/total plus a percentage, average task duration in seconds, average tool calls per task, and total tool calls. Two versions of a tool definition can be run on the same file and compared on those lines. The calculator offers a ready starting point, since its tool description and its `expression` description are empty strings that the code comments mark as unhelpful.

**What should not ship.** `calculator(expression: str) -> str` computes its answer with `eval(expression, {"__builtins__": {}}, {})`. Even with builtins restricted, that call is a demonstration device, and production code should use a safer option such as a math expression parser. The agent loop also dispatches tools through `eval` for demonstration, and a dictionary of functions is the safer mechanism there.